**Q: I'm about to start tuning a prompt for my Claude app. What should I have ready first?**

Anthropic's prompt engineering guide for Claude assumes three things exist before you begin. The first is a clear definition of the success criteria for your use case, meaning a statement of what a good result looks like. The second is some way to test empirically against those criteria, so that you measure results rather than guess. The third is a first draft prompt, since the guide is about improving a prompt you already have. If any of the three is missing, spend time establishing it before you start revising the wording.